A university lab technician copies one extension package onto every machine in the robotics room. On the Linux machines, the Claude Code VS Code extension reports `The Claude Code program for this computer, the Linux (linux-x64) build, could not be found.` The extension searched for the copy of Claude Code bundled inside it and found none built for that computer.

The right fix depends on how much the message says:

* **It says which build the extension holds.** The installed extension package is for another platform. The technician installs the package made for the build that the message names as needed.
* **It doesn't say which build the extension holds.** The technician reinstalls the Claude Code extension from the editor's Extensions view.

In either case, setting `claudeCode.claudeProcessWrapper` to a separately installed `claude` binary is an alternative.